**We have a downtime log but no maintenance history. Can Claude for Manufacturing still rank our worst assets from that?**

No. When no maintenance history exists, the bad actor mode of the plugin's breakdown-diagnosis skill tells Claude to say that the ranking cannot be produced and to explain what would be needed. It is told not to substitute the downtime log alone, because that log describes stoppages rather than assets.

The skill's reasoning is that downtime events and maintenance history answer different questions. A ranking built only from stoppages misses every failure caught before it stopped the machine, which is exactly the population that a good PM (preventive maintenance) programme creates.